About 150 rep actions, fetched as 6 pages of 25, is the ceiling for matching Common Room actions to CRM accounts by domain. Pages stay at `limit` 25 since anything larger overruns the response size. Each request uses `metrics: ["actions"]` and `groupBy: ["action"]`, and Claude keeps following `cursor` until the rows run out. If the question covers more actions, Claude shrinks it (a single rep, segment or month, or only sequence destinations) and states the exclusions to the user. This method is path A, the action-first domain match, in the roi-attribution skill of the Common Room plugin.